File, Type, and Use are three of the requirements on the certificate authority (CA) certificate that you provide for an MCP tunnel in Claude Enterprise. File means one PEM-encoded certificate of at most 8 kB. Type means a private, self-signed root. Use means that the root is dedicated to the tunnel. None of the three names a certificate option, so they hold for **Your own CA** and **Your own server certificate** alike.